**Reading the server's error text from a credential check**

A support engineer, Ravi, wants to tell a partner company exactly what their server said when a stored MCP login was refused. The error text he copied ends mid-sentence, and he wonders whether his own tooling cut it.

When the Claude API beta endpoint `mcp_oauth_validate` tests an MCP OAuth credential in a vault, a captured HTTP response arrives as a `BetaManagedAgentsRefreshHTTPResponse` object, used for both `mcp_probe.http_response` and `refresh.http_response`. It has four fields:

- `status_code`, the HTTP status code
- `content_type`, the value of the `Content-Type` response header
- `body`, the response body
- `body_truncated`, a boolean saying whether `body` was truncated

The `body` has sensitive values scrubbed and may be truncated, so it is not always the server's full reply. Ravi finds `body_truncated` is `true`, which explains the cut, and he sends the partner `status_code` along with the partial text.